# Troubleshooting: Cloud Storage failures with a Claude Tag Google Cloud connection

These entries apply to Claude Tag's federated agent access, on the hosts listed in a Google Cloud connection's **Allowed hosts**.

**Background.** When a cloud connection covers a request, Agent Proxy, which handles Claude's requests to those hosts, replaces the `Authorization` header with the connection's credential. It also rewrites some paths. Both changes stop some requests and tools from working. This is current behavior and may change.

**`gsutil` returns a `401` error.** Requests from `gsutil` fail on covered hosts. Have Claude use `gcloud storage` instead.

**`gcloud storage` can't read an object in a folder.** Check whether the connection has **Path prefixes** for the Cloud Storage host. With prefixes on `storage.googleapis.com`, the JSON API can't find objects whose names contain a slash. Add the bucket's XML API path to the prefixes, such as `/example-reports/` with its trailing slash, and have Claude use the XML API for those objects.

**A valid signed URL is refused.** Agent Proxy adds the connection's token to the request, and Google then checks the identity's access rather than the URL's signature. Give the identity access to the object.

**Go fails to download a large module.** This can happen when the connection covers `storage.googleapis.com`, because Go's default module proxy redirects to a signed URL on that host. Set `GOPROXY` to your own module mirror in the environment variables for the channel, and allow the mirror's host. The mirror must be one that doesn't redirect to Cloud Storage.